"Which region should I type here?" asks the developer of a museum audio-guide app, looking at a location variable carried over from the app's other Google Cloud services. The app is about to use Claude to write exhibit narration.

The answer depends on which Claude offering the project uses. Claude Models on Google Cloud (Anthropic managed), in which Anthropic operates the Claude API, uses the location `global`, so the variable is set to that value.

Claude Models on Google Cloud (Google managed), in which Google operates Claude models as part of Agent Platform, offers a choice of a global, multi-region, or regional endpoint. Its hosts are `aiplatform.googleapis.com`, `aiplatform.us.rep.googleapis.com`, `aiplatform.eu.rep.googleapis.com`, and `{region}-aiplatform.googleapis.com`.

A developer who wants to select a multi-region or regional endpoint finds that choice in the Google managed offering.